**An older NLP tool of ours required Bengali text spelled out in Latin letters. Does Claude want the same preprocessing?**

Drop that step. Spelling a language in another alphabet is called transliteration, and for optimal results Claude should receive text in its native script instead. Send Bengali in Bengali script, Korean in Hangul and Arabic in Arabic script.

Claude processes input in most world languages that use standard Unicode characters, so the original text can go straight into a Messages API request to a model such as Claude Opus 5.6. If your system holds both a native-script version and a transliterated version of the same content, pass the native-script one. The conversion your previous tool needed works against the recommended practice for Claude.